**Q: I'm in the middle of a refactor and Claude Code keeps returning 529 Overloaded errors. Is there anything to do besides sit and wait?**

Switch models. A 529 means the API is temporarily at capacity, and capacity is tracked per model, so moving to a different model lets you keep working. Run this command and pick another one:

```text
/model
```

You can also check status.claude.com, or the provider status page named in the error message, for capacity notices. If you'd rather stay on your current model, try again in a few minutes. The `API Error: Repeated 529 Overloaded errors` message appears only after Claude Code has already retried several times.